**The `Task` tool in Claude Code**

The `Task` tool, which started subagents in Claude Code, is now called the Agent tool. A subagent is a specialized assistant that runs in its own context window, works on a delegated task and returns a summary. Existing configuration is not broken by the rename, because this form still works in settings and agent definitions:

```
Task(...)
```